An owner with neither email nor accounting connected can still finish a reorder in Anthropic's Small Business plugin. If Gmail and Microsoft 365 are both absent, the owner receives the purchase order and vendor message as files to send manually, and that result is considered complete. If no ledger is linked, an import file and summary replace the filed coded memo, giving the manual three-way match (bill, order, receiving ticket) a record to check against. The `restock` skill defines both fallback paths.